Tomasz is about to tell his product lead that moving their agent's tool calls into code will make answers arrive much faster. Before he promises that, the published measurements deserve a look.

Programmatic Tool Calling (PTC) in the Claude API lets Claude write code that calls tools in the code execution environment. In the Claude Cookbook tutorial of November 24, 2025, which analyzed team expenses with `claude-sonnet-4-6`, the comparison table read:

```
Metric Traditional    PTC
       API Calls           4      4
    Total Tokens     110,473 15,919
Elapsed Time (s)       35.38  34.88
 Token Reduction           -  85.6%
  Time Reduction           -   1.4%
```

Elapsed time fell only from 35.38 to 34.88 seconds, or 1.4%, and the table listed 4 API calls for each approach. The gain measured in that run was mainly in tokens. If Tomasz cites this example, it supports a claim about token savings far better than one about speed.